To see current figures for a video model from the terminal, the QuickDesign skill has users query the QuickDesign CLI directly. One model's entry can be pulled from the full list by piping `quickdesign video models` into a `jq` filter on the slug, and its price for a chosen clip length comes from `quickdesign cost` with the `-d` flag. Applied to Kling 3 Pro, with a 5-second duration, the pair looks like this:

```bash
quickdesign video models | jq '.data[] | select(.slug=="kling-3-pro")'
quickdesign cost kling-3-pro -d 5
```